**Q: Since when does the Anthropic Python client follow HTTP redirects without being told to?**

Since version 0.12.0. That release of the Anthropic Python SDK (anthropic-sdk-python), dated 2024-01-25, enabled following redirects by default in the client. A redirect is an HTTP response that points the caller to a different URL, and following it means the client goes on to request that new location. If you are comparing two old installations and one follows redirects on its own while the other does not, check whether they sit on opposite sides of 0.12.0. Version 0.11.0 (2024-01-23) and earlier releases came before this default was switched on.